**Does whitespace really change whether a pipe gets blocked in the example command check for Claude's bash tool?**

It does. Anthropic's Python example splits the command that Claude requests with `shlex.split` and, besides checking the first token against an allowlist, tests each later token:

```python
import shlex

SHELL_OPERATORS = {"&&", "||", "|", ";", "&", ">", "<", ">>"}

for command in ("cat data.txt | grep x", "cat data.txt|grep x"):
    tokens = shlex.split(command)
    print(any(t in SHELL_OPERATORS or t.startswith(("$", "`")) for t in tokens[1:]))
# True, then False
```

Those eight operators are refused only when they stand alone as words. Tokens after the first that start with `$` or a backtick are refused too. In `cat data.txt|grep x`, though, `data.txt|grep` stays a single token, so the pipe slips through. The check is a tripwire for obvious mistakes, and a container or virtual machine is the real control.